**My filter for Claude's text blocks returns an empty array**

*Anthropic Ruby SDK. The Claude API call succeeds and `message.content` clearly has items in it, but `message.content.select { |b| b.type == "text" }` gives me `[]` every time, with no exception. What am I missing?*

The comparison is between two different Ruby types. Each content block, meaning each item in `message.content`, reports its kind through `.type`, and the Ruby SDK returns that value as a Symbol such as `:text` or `:thinking`. A Symbol never equals a String, so `"text"` matches nothing and the filter silently drops everything. Compare with the Symbol instead:

```ruby
message.content.each do |block|
  puts block.text if block.type == :text
end
```

Thinking blocks follow the same rule: test for `:thinking`, not `"thinking"`.